**Can't I just write Claude's whole reply to an .html file? Why would I need to parse anything?**

The Claude Cookbook's frontend aesthetics notebook saves only the code block, not the whole reply. Its system prompt requires Claude to wrap the HTML in triple backticks with the `html` language identifier and says the parser depends on that format. A Python helper then takes the first match:

````python
import re

def extract_html(text):
    pattern = r"```(?:html)?\s*(.*?)\s*```"
    matches = re.findall(pattern, text, re.DOTALL)
    return matches[0] if matches else None

html_content = extract_html(full_response)
if html_content is None:
    raise ValueError("Failed to extract HTML from Claude's response.")
````

Here `full_response` holds Claude's complete reply. When no code block is found, the `ValueError` is raised and no file is saved.